Attestation values and results are separate sets of identifiers in claude.ai Security posture. An attestation, a person's recorded statement about a recommended control, is `completed`, `accepted_risk`, or `control_failed`. A result, the outcome given to each control, is `passed`, `failed`, `not_attested`, or `descriptive`. The label Failed appears in both sets: as an attestation it is written `control_failed`, and it produces the result `failed` unless the control is one that is not rated.